**Q: So I listed Linear's MCP server under `mcp_servers` on my Claude Managed Agents agent and figured I was done. A teammate says something is missing. What?**

The toolset entry. Declaring an MCP (Model Context Protocol) server tells the agent which server to connect to, while access to that server's tools is granted per server through an `mcp_toolset` in `tools`. Its `mcp_server_name` has to match the `name` that you gave the server:

```json
{
  "mcp_servers": [
    { "type": "url", "name": "linear", "url": "https://mcp.linear.app/mcp" }
  ],
  "tools": [
    { "type": "mcp_toolset", "mcp_server_name": "linear" }
  ]
}
```

The string `linear` links the two parts. Neither part holds credentials, which come from a vault attached through `vault_ids` when the session is created.